**Turning a PDF into a string Claude's API accepts inline**

Before a PDF can go inline to the Claude Messages API, its raw bytes have to become base64 text. In Python, first obtain the bytes: download a hosted file from its address (`pdf_url`) while following redirects, or read one from disk in binary mode. Then pass them through `base64.standard_b64encode` and decode the result as UTF-8. That value fills `data` in the `document` block's source.

```python
import base64
import httpx2

pdf_data = base64.standard_b64encode(
    httpx2.get(pdf_url, follow_redirects=True).content
).decode("utf-8")

# Or, from disk:
# with open("document.pdf", "rb") as f:
#     pdf_data = base64.standard_b64encode(f.read()).decode("utf-8")

block = {
    "type": "document",
    "source": {"type": "base64", "media_type": "application/pdf", "data": pdf_data},
}
```